**Q: Before I start coding, can someone map out where the vault operations for Claude Managed Agents live on the Java client?**

They sit at two levels, both in the beta namespace of the Anthropic Java SDK. A vault is the container that holds credentials for MCP servers. Calls that act on the vault itself hang off `client.beta().vaults()`, where you use `create` to make one and `archive` to retire one. Calls that act on the credentials stored inside a vault are one step deeper, on `client.beta().vaults().credentials()`, where `create` adds a credential and `update` changes it.

```java
client.beta().vaults().create(vaultParams);
client.beta().vaults().archive(vault.id());

client.beta().vaults().credentials().create(vault.id(), createParams);
client.beta().vaults().credentials().update(credential.id(), updateParams);
```

The parameter objects are a `VaultCreateParams`, a `CredentialCreateParams` and a `CredentialUpdateParams`, in that order.